One hard-coded string names the model throughout a supply-chain risk scanner. That worked while the scanner ran in one place, but the verified organization behind it now deploys to several clouds.

Claude Mythos 5.1, which requires verification, has three different model IDs depending on the platform, so a lookup table should replace the constant:

```python
MYTHOS_5_1_IDS = {
    "Claude API": "claude-mythos-5-1",
    "Microsoft Foundry": "claude-mythos-5-1",
    "Claude Models on Google Cloud (Google managed)": "claude-mythos-5-1",
    "Claude Models on Google Cloud (Anthropic managed)": "claude-mythos-5-1",
    "Amazon Bedrock": "anthropic.claude-mythos-5-1",
    "Amazon Bedrock (bedrock-runtime)": "global.anthropic.claude-mythos-5-1",
}
```

In this Python table, four platforms share the bare ID. Only the two Amazon Bedrock entries differ: Amazon Bedrock puts `anthropic.` in front, and Amazon Bedrock (bedrock-runtime) puts `global.anthropic.` in front.